Chloe, a journalist, created a second personal Claude account under a new email address. She has downloaded her chat history from the old account and is hunting through the new account's settings for a place to upload it.

There is no such place. Data from a Claude data export can't be imported into another personal Claude account. Anthropic also doesn't support migrating data between personal accounts.

The export still gives Chloe her own copy of the old account's conversation data and user data, but those chats won't appear in the new account. The move that Claude does offer applies to a different case: a person joining a Team or Enterprise organization with the same email address as their personal account.